Lena, a solo consultant setting up Claude Platform for a client, wants a single terminal command that makes the client's integration bot an admin of one workspace, without writing any program.

The Claude API's Create Service Account Workspace Member endpoint works directly from curl:

```bash
curl https://api.anthropic.com/v1/organizations/workspaces/$WORKSPACE_ID/service_accounts \
    -H 'Content-Type: application/json' \
    -H 'anthropic-version: 2026-10-21' \
    -H "Authorization: Bearer $ANTHROPIC_API_KEY" \
    -d '{
          "service_account_id": "svac_01SDCCSbTxrXDpWc1phhtcfK",
          "workspace_role": "workspace_admin"
        }'
```

Despite the variable name, the bearer token must be an OAuth access token with the `org:admin` scope, from `ant auth login --scope org:admin` or a workload identity federation rule. An Admin API key is not accepted. Lena sets `$WORKSPACE_ID` to the workspace's ID and swaps in the bot's own service account ID. The `anthropic-version` header is optional.